**The bare placeholder `<[binary: 12kB]>`**

`<[binary: 12kB]>` is an example of a bare placeholder, a short marker in an eval trace noting that a non-text payload occurred without preserving it. When hill-climbing a Claude-powered app on an eval, this form is a fallback and applies only if the payload genuinely isn't worth keeping. Any image or binary with value belongs in a sidecar file, a separate file that the trace points to with a markdown image reference or a link, so that the real content remains available to open.